A developer scheduling an upgrade sprint wants to know what she will have in hand on the day a new Model Context Protocol (MCP) specification comes out, and whether her code that handles version strings must change format.

SEP-3398, an MCP process proposal accepted 2026-10-14, describes release day. SDKs in Tier 1 of the MCP SDK tiering policy publish stable support before the specification itself is published, in line with their existing feature-support commitments. On the day, four things are published: the dated specification, the release notes, implementation and migration guidance, and the SDK readiness summary. Protocol versions keep their date-based format. A delay in an individual SDK does not hold back the specification, so she should check the readiness summary and release guidance for her SDK before starting.